**Worked Example: A Tear Sheet for a Private Company**

Suppose that a user asks for a tear sheet on a privately held company and adds, "we sell data analytics to banks". The tear-sheet skill in the S&P Global plugin (anthropics/financial-services) directs Claude as follows.

The request names a company but no audience, so Claude asks. The options are Equity Research for buy-side or sell-side analysts evaluating an investment, IB / M&A for bankers profiling a company in a transaction context, Corp Dev for internal strategic teams assessing an acquisition target, and Sales / BD for commercial teams preparing for a client meeting. This user chooses Sales / BD. Comparable companies and page length are optional inputs, and with no length stated the audience's default applies. Had only a ticker been given, an initial query would have resolved the full name.

Private status does not change how Claude queries, since S&P Capital IQ covers private companies, but fewer results are expected. Claude leaves out stock price, 52-week range, beta, stock performance, consensus estimates and trading comps. It builds on the business overview, relationships, ownership structure and whatever financials exist, and it displays "Private Company" prominently in the header.

The remark about selling to banks was volunteered, so it feeds the relevant synthesis section, such as Conversation Starters. Claude would not have prompted for it.

Two bullet styles appear in the script:

```javascript
createBulletList(items, "synthesis")
createBulletList(items, "informational")
```

Conversation starters take the first, as do earnings highlights, strategic fit and integration considerations. Relationship entries take the second.